**Why one context-management config does not fit every agent**

Agents differ in how their context grows, so a setting that suits one workload can be wrong for another. A production configuration on the Claude API should therefore follow the agent's actual job and growth pattern, treating defaults as the place to begin. The adjustable parts include the threshold at which a feature fires, custom instructions, and a list of tools to leave alone. These knobs belong to compaction (`compact_20260112`) and tool-result clearing (`clear_tool_uses_20250919`), where they appear as fields such as `trigger` and, for clearing, `exclude_tools`.